**I like most of the plugins Claude Code pulls in from my claude.ai account, but one of them just gets in my way in the terminal. Do I really have to switch off syncing for everything?**

No, you can disable that one plugin alone. Claude Code loads each plugin synced from your claude.ai account as `<name>@synced`, so set that name to `false` in the `enabledPlugins` setting. For a plugin called `report-helper`, the entry inside `enabledPlugins` is:

```json
"report-helper@synced": false
```

This works for a synced plugin that your organization doesn't require. The broader switch, `"syncClaudeAiPlugins": false` (Claude Code v2.1.273 or later), stops downloading and loading all synced plugins, which is more than you need here.